**What to do when a Claude Desktop on 3P installation or setup fails**

An administrator whose rollout of Claude Desktop in third-party inference mode (Claude Desktop on 3P) fails during installation or setup has two routes. One is to match what the device shows against the symptoms in the troubleshooting guides. The other is to prepare details for the organization's Anthropic representative. To do that, open Claude Desktop on the device, go to **Help → Troubleshooting → Generate Diagnostic Report**, and then click **Export to file**. The result is the diagnostic report, a `.zip` that includes `managed-config.txt`, `provider-status.txt` and `deployment-mode.txt`.